An IT lead at an architecture firm manages Claude Desktop for the company, which runs it on a third-party cloud. A partner asks her whether there is any recent news about seeing how much Claude work goes toward each client.

There is. On December 8, 2026, Anthropic's Claude changelog announced that Cowork usage tags were in beta on third-party clouds. Usage tags are labels, such as client, that people fill in on their Cowork projects, and admins can view usage broken down by them.

The entry was filed under the Claude product, the Desktop surface and the IT and admins department, so it was addressed to people in her role. Two conditions came with it: the feature was announced as a beta, and it was for organizations running Claude Desktop on a third-party cloud. Her firm meets that deployment condition.